**The Unified Claude switch in the Enterprise Admin Console**

The **Unified Claude** switch is how admins who use the Enterprise Admin Console control Unified Claude, the single **Claude** tab for quick chats and agentic tasks in Claude Desktop on third-party platforms (3P). To reach it, open **Organization settings**, go to the **Capabilities** page under **Desktop 3P**, and look under **Allowed surfaces**.